**Why not widen a Linked billing app's scope to read usage**

Granting `org:admin` reaches far past usage reports, because the scope spans the entire Admin API. That matters for a Linked billing app (Claude Platform OAuth, beta) that wants data from the Usage and Cost Analytics API, which requires an Admin API credential. The app already holds a token whose federation rule gives `workspace:developer` by default, and upgrading it can look convenient. That token belongs to the operator service account, which should neither make these calls nor be given `org:admin`.